# Questions About Release-Day Chores in Claude Code

**Can Claude Code look for security problems before a release?**

Yes. Ask it to delegate the review to a subagent, and name the directory to cover:

```text
use a subagent to review src/api/ for security issues and report what it finds
```

**Does review only apply to code?**

No. Claude Code can also check a document ahead of its formal review. List the kinds of issue that matter and say where the document goes next:

```text
review launch-post.md for unsupported claims, missing attributions, and brand-guideline issues and list anything I should fix before it goes to legal
```

**How do I see what happened in a conflict resolution?**

Ask for the account in the same prompt: `resolve the merge conflicts in this branch and explain what you kept from each side`.

**Do I have to write the commit message?**

Claude Code can generate it. Send `commit these changes with a message that summarizes what I did`.

**Where do release notes come from?**

They are drafted from git history. Give Claude Code two versions and the categories to sort changes into:

```text
compare v2.3.0 to v2.4.0 and draft release notes grouped by feature, fix, and breaking change
```

**Can it write the CI configuration too?**

Yes. State what the workflow does and what triggers it:

```text
write a GitHub Actions workflow that runs the tests and deploys to staging on every push to main
```

**Should these prompts be sent exactly as written?**

They are starting points. Replace `src/api/`, `launch-post.md`, the version numbers, and similar details with your own before sending them to Claude Code.